**Writing a runbook for rejected uploads**

Noor administers the Claude API account for an engineering consultancy. Developers sometimes message her when an upload of updated skill files comes back with status 400, and she wants a runbook with one entry for each named cause.

The beta Create Skill Version method (`POST /v1/skills/{skill_id}/versions`) can return five specific error codes with HTTP status 400:

- `claude_code_key_creator_not_member`
- `cmek_key_disabled`
- `cmek_key_network_blocked`
- `organization_on_hold`
- `storage_quota_exceeded`

Each code appears in the response body as the value of `error.details.error_code`, so Noor's first instruction to developers is to send her that value along with the status. Her runbook needs two more notes: the method's remaining specific code, `cmek_context_unavailable`, arrives with status 503 instead of 400, and the general HTTP errors that any Claude API method can return are also possible.